**Backing Claude's memory with your own storage**

Suppose Claude's memory files should live in a database, in cloud storage, in encrypted files or on disk, and you would rather not write the tool-use loop (exchanging `tool_use` and `tool_result` blocks) by hand. Four Claude SDKs handle that loop and the tool interface for the memory tool through helpers in their beta namespaces. In Java, the helper to implement is `BetaMemoryToolHandler`. For TypeScript it is `betaMemoryTool`. C# and Python share one name, the class `BetaAbstractMemoryTool`, which you subclass.